**Q: How does the k12-lesson-differentiation skill write up the parts of a science lesson where the whole class works together?**

Anthropic's `k12-lesson-differentiation` skill organizes its science teacher plan by lesson phase, and a whole-class phase gets its own heading in the form "[Phase Name — whole class]". Under that heading, the template asks for three things: the teacher's facilitation moves, the key questions, and what not to do. Lessons where use of the OpenSciEd curriculum is confirmed get two additions. One is a consensus model update move, and the other is a reference to the Driving Question Board (DQB). The template specifies those two additions for OpenSciEd-confirmed lessons only.